A software vendor sells an event staffing agent that each customer runs on its own preferred cloud. The product manager wants a "what the agent is doing" line between tool calls and asks whether any customer would be left without it.

The feature is progress updates: notes that supported models, such as `claude-opus-5-5` and `claude-sonnet-5-6`, write before tool calls. It is in beta on each of these platforms:

- Claude API
- Amazon Bedrock
- Amazon Bedrock (bedrock-runtime)
- Claude Platform on AWS
- Claude Models on Google Cloud (Anthropic managed)
- Claude Models on Google Cloud (Google managed)
- Microsoft Foundry

The beta header is `thinking-display-updates-2026-08-18`. On bedrock-runtime, it is sent in the request body's `anthropic_beta` array. Progress updates are eligible for zero data retention (ZDR), with restrictions that apply to Covered Models.